A freelance translator runs two small tools that a friend wrote for him. One drafts product descriptions with Claude Sonnet 4, and the other reviews long manuscripts with Claude Opus 4. Both have started failing, and he asks what he should switch to.

Anthropic gave a recommendation when it announced the retirement of those two models on June 15, 2026. Its notice reads: "We recommend Claude Sonnet 4.6 and Claude Opus 4.8." A change is needed because all requests to Claude Sonnet 4 and Claude Opus 4 on the Claude API now return an error.

In practice, each tool sends a model ID, the string that names the model for a request. He asks his friend to remove `claude-sonnet-4-20250514` and `claude-opus-4-20250514` and to point the tools at the models Anthropic recommended, Claude Sonnet 4.6 and Claude Opus 4.8.